Instruments and market data are covered, for Public investors working in Claude, by tools such as `get_quotes`, `get_price_history` and `get_bond_details`, along with `get_instrument` and `get_all_instruments`. All five appear in the tool list of Public Holdings, the Claude marketplace connector whose listing says that users can research assets across equities, options, bonds and crypto.